# The Read tool in the TypeScript Agent SDK

`Read` is the tool through which Claude, running under the TypeScript Agent SDK, opens files on the local filesystem. It handles text files, images, PDFs and Jupyter notebooks. Its input has one required field and four optional ones:

```typescript
type FileReadInput = {
  file_path: string;
  offset?: number;
  limit?: number;
  pages?: string;
  allow_large?: boolean;
};
```

Two of the optional fields serve particular file types. The `pages` string selects a PDF page range, for example `"1-5"`. The `allow_large` boolean concerns text files: it lets Claude read beyond the usual size limits, provided the session's context window has room for the content. That field needs Agent SDK v0.3.296 or later, the release that bundles Claude Code v2.1.296.

## How PDF content reaches Claude

The contents of a PDF arrive inside the `tool_result` content of the `Read` call, which is the result returned for that call. Both possible layouts open with a summary `text` block and differ in what follows it.

- **The `pdf` output:** a `document` block comes after the summary.
- **The `parts` output:** one block per extracted page comes after the summary. A page appears as an `image` block, or as a `text` block naming the page when Claude Code couldn't render it as an image.

Code that walks a `parts` result should therefore expect `text` blocks among the pages and not only images.

Older releases placed the content elsewhere. Before Agent SDK v0.3.242, Claude Code delivered the file's contents as a separate `user` message that followed the tool result.